**Why the Claude Cookbook zoom tool magnifies to the full image budget**

The Claude Cookbook zoom tool, written in Python, does more than crop: it scales each crop up to the largest size the model's image limits allow. Claude measures images in visual tokens, one for each 28x28-pixel patch. A crop drawn larger spreads every element inside it over more of those patches, and small details become legible as a result. For high-resolution-tier models such as `claude-fable-5` and `claude-sonnet-5`, the ceiling is 2576 pixels per side and 4784 visual tokens; standard-tier models stop at 1568 pixels and 1568 tokens.